**Q: Okay, so I hand over my old launch reviews during product-legal setup. What is Claude actually looking for in them?**

The cold-start-interview skill of the product-legal plugin, in Anthropic's claude-for-legal repository, tells Claude to extract four things from these seed documents. First come the categories you actually check, whether you follow a formal framework or work freestyle. Second is your risk calibration: for each launch, what was raised, what was blocked and what was waved through, built into a table. Third is the output format, meaning memo, ticket comment or checklist, along with length, tone and structure. Fourth are common patterns, because the same issue appearing across multiple launches is a systemic thing to note.